**Building a client-side prefix digest in Python**

When a Claude API model with preserved thinking (Claude Fable 5.1 or Opus 5.5+, for example) drops a `thinking` block, something bound to its `signature` may have changed: `system`, `tools` or an earlier message. A digest computed from the outgoing request body finds the request where that happened.

```python
import hashlib, json

def h(value):
    return hashlib.sha256(json.dumps(value, sort_keys=True).encode()).hexdigest()

def digest(body):
    messages, per_block = body["messages"], {}
    for i, m in enumerate(messages):
        if isinstance(m["content"], list):
            for j, block in enumerate(m["content"]):
                if block["type"] == "thinking":
                    per_block[block["signature"]] = h([messages[:i], m["content"][:j]])
    return {
        "system": h(body.get("system")),
        "tools": h({t["name"]: t for t in body.get("tools", [])}),
        "messages": per_block,
    }
```

The three hashes cover the canonical `system`, the `tools` keyed by name, and the history up to each replayed thinking block. `tool_choice` is not hashed, because the check does not compare it. Compare digests across consecutive requests of one conversation. They are your own record, so they work without the `anthropic-thinking-prefix-mismatch` header, which Anthropic has not published and which may change or stop.

Store the digest, in tests and in production telemetry, with these fields:

- conversation id and turn index
- number of thinking blocks replayed
- each `input_transformations` entry (the response array that reports dropped blocks)
- the mismatch header, when it arrives
- HTTP status, plus the error text on a 400
- request id

The API's signals never identify the code that made the edit. The header's `pattern` and `changed_validated` fields suggest where in the request to look, a diff of the request pair shows the change, and a code scan finds the code that wrote it.